**Compaction options for message threads?**

On-demand compaction isn't one of them. That beta feature (header `compact-2026-09-04`), where your application sends the `compaction` parameter to get a summary at a moment it picks, is not available with message threads.

Threshold compaction, which compacts at a token threshold, is partly open to you. A thread accepts one form of it on three platforms: the Claude API, Claude Platform on AWS, and Claude in Microsoft Foundry.

So the choice depends on what matters more. If you stay on threads on one of those platforms, use the threshold form that threads accept. If your code has to decide exactly when a summary is made, run that conversation without message threads and use on-demand compaction.